**We have one reviewer agent and several repositories. Do I need a separate Claude Managed Agents agent for each repo?**

No, because the repository is specified on the session, not on the agent. Each `client.beta.sessions.create(...)` call takes a `resources` list, and a `github_repository` entry in it supplies the codebase for that session. It sits alongside `agent`, `environment_id`, `async_tools` and `title`. In Python:

```python
import os

session = client.beta.sessions.create(
    agent={"type": "agent", "id": agent.id, "version": agent.version},
    environment_id=environment.id,
    async_tools={"type": "enabled"},
    title="Code review session",
    resources=[
        {
            "type": "github_repository",
            "url": "https://github.com/owner/repo",
            "mount_path": "/workspace/repo",
            "authorization_token": os.environ["GITHUB_TOKEN"],
            "checkout": {"type": "branch", "name": "main"},
        }
    ],
)
```

Keep the stored agent ID and change `url` from one session to the next.